**My request handler fires hundreds of times a day. Which Managed Agents object gets created inside it, and which outside?**

The session goes inside the handler, and agent creation goes outside it. Claude Managed Agents (beta) has a mandatory flow: Agent (once) → Session (every run). An agent is the saved configuration that holds `model`, `system` and `tools`. You create it a single time and afterwards reference it by ID. A session is what each run gets, so hundreds of runs mean hundreds of sessions and still only one agent. In SDK terms, agent creation falls under `client.beta.agents.*` and the per-run work falls under `client.beta.sessions.*`. If your handler creates an agent on every request, move that call into setup code and keep the ID.